After granting a paralegal more spending room through a script, a law office administrator named Beatriz wants proof that the new cap landed on that one person and in the right currency.

The response from the Claude API's Approve Spend Limit Increase Request endpoint includes a `spend_limit` object, the configured cap on metered spend for one scope and period. It has `"type": "spend_limit"` and the fields `id`, `amount`, `auto_raise`, `created_at`, `currency`, `is_enabled`, `period`, `scope` and `updated_at`. For a per-user limit, the scope names the member:

```json
"scope": {
  "type": "user",
  "user_id": "user_01WxYzAbCdEfGhJkMnPqRsTu"
}
```

Beatriz compares `scope.user_id` with the paralegal's ID, then reads `amount` in the minor unit of `currency`, so `"50000"` with `"USD"` is $500.00. Her script guards against `spend_limit` being `null`, which its type permits.